Priya is designing a Model Context Protocol (MCP) tool whose natural result is a plain list of weather warnings. Her first draft declares the whole result as an array. Some of her colleagues connect with older client software, and she wants the tool to work for them too.

MCP clients that use protocol version 2025-11-25 or earlier accept only an object at the top level of a tool's output schema, the declaration of the result's shape. The fix is to put the list under a key. The `get_alerts` tool in the Ruby MCP SDK weather tutorial does so, shown here without its description and item fields:

```ruby
output_schema(
  properties: {
    alerts: { type: "array" }
  },
  required: ["alerts"]
)
```

The returned data follows the same wrapping, `structured_content: { alerts: alerts }`, rather than the bare array. The top level is then an object, which those older clients accept.